Scanned sheet music is bulky, and an orchestra's archive team fears that its cataloging agent might one day commit a whole folder of raw scans and upload it in one go. So far the safeguard is a sentence in the agent's instructions asking it to be careful.

The self-hosted Claude Managed Agents server can enforce a ceiling itself. `git.max_push_bytes` (`CMA_GIT__MAX_PUSH_BYTES`) is the most bytes that a single push can send. Left alone, it is `2147483648`, which is 2 GiB. The team can lower it, but not below `1048576`.

The value belongs in the server's YAML settings file, which is `compose.config.yaml` on Docker Compose. After editing it, the operator restarts the server and confirms that it shows `healthy`, because the restart succeeds even when the server can't start:

```bash
docker compose restart cma-server
docker compose ps cma-server
```